**What comes back after redacting a memory version on Amazon Bedrock**

A successful request to redact a memory version with the beta Claude API on Amazon Bedrock is answered with a record from the memory's history. That record covers one change to the memory and identifies who made it. Its type in the API is `BetaManagedAgentsBedrockMemoryVersion`, which is the return value of the Redact a Memory Version endpoint.